`low`, `medium`, `high` and `xhigh` are effort levels on Claude Fable 5, and each suits a class of workload. The first two fit routine work. `high` is the one to use by default for most tasks, while `xhigh` is meant for the most capability-sensitive workloads. Effort is the main lever on this model for deciding how intelligence, latency and cost are traded against one another.